Claude Managed Agents is described by Anthropic as ideal for long-running, complex work that spans many systems. With the Amazon Bedrock version, developers can build agents for four kinds of work. To modernize legacy systems, agents rewrite codebases in a new language, refactor logic or replace outdated APIs. To protect against threats, they manage incidents, patch vulnerabilities and write detection rules. To speed up research, they run experiments, analyze the results and iterate until they reach the target. When running audits, they gather evidence, test controls and report what needs to be fixed.